An external import in Claude Code is an `@path` import in a project-level memory file, such as a project CLAUDE.md, whose path resolves outside your working directory. `@~/.claude/my-project-instructions.md` is one example. The first time you start an interactive terminal session in a project that has external imports, Claude Code shows an approval dialog listing the files. The dialog protects you from files other people commit to a shared project. Declining leaves the imports disabled, and the dialog doesn't appear again.